To save clicks, an administrator at a ceramics studio network plans one big "kiln staff" permission bundle that contains the smaller ones and is handed to every new account automatically.

That shortcut breaks the rules for a Keycloak realm that accepts workload authorization grants from a self-hosted Claude Managed Agents deployment. There, each scope of the MCP server, which hosts the agents' tools, needs a realm role that meets three conditions:

* It holds no other role.
* It stays out of the default roles.
* It stays out of every group.

So the administrator creates a plain role for the kiln-booking scope and a separate plain role for the firing-log scope. Each role is then assigned on its client scope's **Scope** tab and directly to the users of the agents that have that scope.